A fishing-charter booking assistant gets long chats in summer, and its developer plans to lower the summarizing cutoff midway through any conversation that grows quickly. The chats run as message threads, the append-only conversations of the Claude Messages API.

Threshold compaction (beta) does the summarizing, but its settings on a thread are decided once. The `compact_20260112` edit and two beta headers, `message-threads-2026-08-12` and `compact-2026-01-12`, go on every request of the thread, beginning with the create request. They are fixed fields, so they must stay identical from one request to the next, and the `trigger` value is part of that rule.

The developer should pick a trigger up front, or accept the default of 150,000 input tokens. On a thread the edit also needs `pause_after_compaction` set to `true` and no `instructions`. Supported platforms are the Claude API, Claude Platform on AWS, and Claude in Microsoft Foundry.